**We've run a fleet of agents for a while. If we go modular, my understanding is that a better prompting technique can reach all of them through one central change. Correct?**

Yes. In the modular approach from Anthropic's guide "Building effective AI agents," prompts live in centralized configuration files or libraries, so updating the central configuration rolls out enhanced prompting techniques across all agents. Tools get a similar benefit: the guide says new tools are easily integrated into modular agent frameworks, and that as new AI capabilities emerge, a componentized architecture offers natural integration points without system-wide refactoring. It adds that modular agents can scale organically, particularly those built on frameworks like LangGraph or Mastra.